Strands Agents is an open source SDK (software development kit) for building and running agents with minimal code. Anthropic's financial services guide to building autonomous AI agents says it accelerates how financial teams build Claude-powered autonomous agents. It does so by eliminating boilerplate code, which leaves teams to focus on business logic.